Tickets for a concert series go on sale Friday, and the box-office assistant's developer wants it on a new workspace by then. She needs to know what stands between saving the settings and redirecting buyers.

For Enterprise Frontier Safeguards (EFS, in beta) on Claude Models on Google Cloud (Anthropic managed), the checks are:

1. Send test requests with no sensitive data, using the new workspace's ID.
2. Confirm a new object under `safeguards-data/slab/` in the organization's folder of the bucket.
3. Wait 10 minutes from that first object, sending tests only and leaving buyers on existing workspaces.
4. On the Claude Console's Workspaces page, select the workspace and verify that **Cases, transcripts** under **Data retention** shows the bucket.

Step 2 doesn't count if another workspace already sends data to the bucket. Then, or if step 4 fails, she goes to her Anthropic account team before sending real traffic.